**Q: Our team has one site on Astro and another on Next.js. Does the Netlify Skills plugin account for frameworks like these, and which Netlify conventions does it favor?**

Both frameworks are named in the plugin's marketplace listing. Netlify Skills, a plugin for Claude Code, emphasizes framework-aware adapters for Vite, Astro, Next.js and TanStack.

The listing presents those adapters as one of three current Netlify conventions that the plugin stresses. The other two are v2 functions and the call for reading environment variables:

```js
Netlify.env.get()
```

Framework adapters are also among the subjects that the plugin's skill references cover, alongside serverless functions, configuration, and CLI and deployment.